`cannot_sign_out_primary_owner` is a sign-out error in the Claude platform's beta organization Users API, and it carries HTTP status 400. It means the member named in the Sign Out User request is the organization's primary owner. No API key or token can sign that person out, so switching credentials does not change the result.

```
error_code: "cannot_sign_out_primary_owner"
```